`/written-consent`, a skill in the corporate-legal plugin of Anthropic's anthropics/claude-for-legal repository, gives Claude a first instruction before any drafting: load the Board & Secretary part of this file.

```
~/.claude/plugins/config/claude-for-legal/corporate-legal/CLAUDE.md
```

Four things are held under Board & Secretary there: the consents repository, the resolution language, the state of incorporation and the board composition.